The release plan at a food-truck scheduling app has two tickets. One makes the dispatch agent send a signed token with its tool calls, and the other teaches the MCP gateway to verify that token. The agent ticket is finished first, and its author wants to ship it today.

It should wait. On self-hosted Claude Managed Agents, agent identity has the server sign a short-lived JSON Web Token (JWT) naming the agent, and the receiving MCP server or gateway checks it against published public keys. The receiver has to accept an agent's tokens before the agent begins sending them. In the reverse order, the agent's calls can fail. So the gateway change ships first, and the agent's MCP server entry gets its `auth` field afterward:

```yaml
mcp_servers:
  - type: url
    name: tickets
    url: https://mcp-gateway.example.com/tickets
    auth:
      type: agent_token
      audience: https://mcp-gateway.example.com
```